**Q: Where does `modernize-verify` look for the modernized code, and does it judge my parity harness folder too?**

The code-modernization plugin's `modernize-verify` command for Claude Code finds what was built according to the kind of move, with `$system` standing for the system name you pass:

- A rewrite is each folder in `modernized/$system/`.
- A same-stack uplift, a move to a newer version of the same technology, is the working copy `modernized/$system-uplifted/`, whose units are named in the Code and Command lines of `BASELINE.md`.
- A reimagine is each service in `modernized/$system-reimagined/`.

Your parity harness is not judged if it holds only test code and the files that build it. Such a folder counts as test tooling, is listed as not judged, and is left out of the verdict.